Asking for 200 items per page from a Claude Tag API list fails with `400`, and so does asking for 0, because the permitted page size is 1–100 on every list. A request that specifies no size gets the default of 20. The parameter is `limit`, written `Limit` in the C# and Go SDKs. Whatever the size, items arrive newest first by `created_at`, the only order available in this beta API for Claude Enterprise organizations.